Wrong totals, misapplied rules or bad rankings inside JSON from Claude Sonnet 5.5 can trace back to skipped thinking. On multistep tasks with a JSON answer, this model often goes straight to the reply, most noticeably when effort is `low` or `medium`. The skip can cost accuracy when the response text has room for nothing except the JSON, so no working can happen there. That is the situation with the Claude API's structured outputs feature.